**Q: Our LLM gateway maps upstream `400` responses to `422` but leaves the provider's message alone. If the provider rejects thinking blocks, do Claude Desktop on 3P users get stuck?**

Not in Claude Desktop 18.19841.1 or later. On models with preserved thinking, the provider can reject a request over its earlier thinking blocks, and those versions handle a `422` that keeps the provider's message by removing the earlier thinking blocks and retrying. The user sees only the reply.

In earlier versions of Claude Desktop, a changed status code makes each later message in the conversation fail. The gateway requirement is still to forward the provider's status code and error body unchanged.